# How to cover quantities, cost basis and fair value at period end in TRES Finance

Three TRES Finance reports address period-end work, as described in the report catalog of the tres-report-advisor skill in the TRES Finance plugin for Claude Code. A roll forward bridges an opening figure to a closing figure over a period.

1. **Check asset movement.** Export Asset Roll Forward (`ASSET_ROLL_FORWARD`, a Reconciliation Report). It has an Overview tab and a 19-column raw_data tab. Open Balance, Inflows, Outflows, Fees, Close Balance and Internal Transfers are all in token units, alongside a boolean Safety Check. The report serves month-end reconciliation, treasury reporting and auditor deliverables on asset movement. To investigate discrepancies, filter Safety Check = False.

2. **Add transaction detail if it is needed.** Asset Roll Forward stays at summary level and holds no individual transaction dates. The catalog's instruction is to export the Transaction Ledger as well when transaction detail is wanted.

3. **Close cost basis.** Asset Roll Forward is the quantity-only version of Cost Basis Roll Forward, so cost basis figures come from the latter. The catalog describes Cost Basis Roll Forward as the auditor-ready cost basis reconciliation report. Use it for the period-end cost basis close, to reconcile realized gains to P&L, to track unrealized gains, and to give auditors a summary plus a breakdown.

4. **Mark to market.** Generate the Revaluation report at period end for mark-to-market journal entries. Its API type is spelled `REEVALUATION`, and it is also a Reconciliation Report. The one raw_data tab includes Cost Basis ($), Fair Market Value ($), Unrealized Gain/Loss ($), Impairment ($), Impairment Recovery ($) and Accounting Standard. Revaluation supports US GAAP and IFRS, with uses covering impairment testing (ASC 350), fair value reporting (ASU 2023-08) and the IFRS revaluation model (IAS 38).